The frontend-design skill in anthropics/claude-plugins-official includes a warning for the coding stage: be careful in structuring CSS selector specificities, the rules that decide which selector's styles take precedence. The skill says it is easy to generate CSS classes that cancel each other out, especially with selectors like `.section` and `.cta`, which it describes as type-based and element-based respectively. It adds that this can often happen with padding and margin between sections.